# Dialogue: what a Claude subagent knows when it starts

*Two engineers are reading Anthropic's Python orchestration mode example for the Claude API, where a main loop called the orchestrator hands subtasks to parallel subagents.*

**Ines:** If the orchestrator has already explored the repository, does a subagent see that history?

**Tomas:** No. `run_subagent(model, prompt)` opens a new conversation, and its one starting message is the subtask prompt in a user turn. Whatever context the subtask needs has to be in that prompt.

**Ines:** What about the system prompt?

**Tomas:** It has a separate one:

```python
subagent_system = (
    "You are one agent in a larger parallel fan-out, assigned a single subtask. "
    "Investigate it directly, using bash to check facts rather than guessing, and finish "
    "by calling report_findings exactly once. Return findings, not narration."
)
```

That sets the role, requires checking facts with bash, and names one call as the finish line.

**Ines:** Could it split its subtask further?

**Tomas:** It receives `tools=[BASH_TOOL, REPORT_TOOL]`. The `Workflow` tool, which starts fan-outs, isn't offered to it.

**Ines:** Who catches a wrong finding?

**Tomas:** A second wave that starts once the first is done. Verifiers go through the same subagent path, but their prompt asks them to refute a given result.

**Ines:** By rereading the report?

**Tomas:** By going back to the material and deriving the claims again themselves. The prompt includes the sentence "Default to refuted if uncertain."

**Ines:** So refuted results get thrown away?

**Tomas:** They're kept. The orchestrator is handed the original result next to its verdict, so it can judge the two together. Bear in mind that a refuted verdict may reflect doubt as well as contrary evidence.